An engineer with paperwork in both the United States and Germany knows what she has to get done, but she does not know which official form goes with each errand.

In the Basic Docs plugin for Claude, the component named basicdocs-forms finds the form for a task and fills out government forms from the chat. The marketplace listing names what it handles: the W-9, the I-9, USCIS forms (I-130, N-400), the U.S. passport application (DS-11), and forms of Germany and other countries. She can describe the task without knowing a form number, since finding the form is part of what the component does, and her answers in the conversation supply the entries. The listing notes that Basic Docs is not legal advice and hands nothing in, so she submits the forms herself.